**Q: I'm curious what Anthropic took away from letting companies use Claude Security before the beta. Did it say what users cared about most?**

It did. In the public beta announcement, Anthropic said it had refined Claude Security over the previous two months based on production use across hundreds of enterprises, and it listed three lessons. First, detection quality is paramount, because high-confidence findings are what speed up security work. Second, time from scan to fix is the metric that matters: several teams went from scan to applied patch in a single sitting, instead of days of back-and-forth between security and engineering teams. Third, teams want ongoing coverage rather than one-off audits, which is why Anthropic added the option to schedule scans.